"Failure taxonomy" refers to a set of counts in a `/claude-api hillclimb` report, included when the eval's zero-scoring cases have mixed causes. It states how many failures were refusals, how many were harness or serving errors, and how many were timeouts, set against the number of genuine capability misses by the Claude-powered app. The breakdown exists because a single failure rate hides why those cases scored zero.